**Decision guide: choosing a first move in agentic AI security**

Jason Clinton, Deputy CISO at Anthropic, writes in his CISO guide to agentic AI that a framework is useful only if it changes a decision. The situations below are matched to his recommendations.

**If one agent use case has the most internal pressure,** run it through the guide's four questions, which cover untrusted content, actions, blast radius and observability. The aim is to find the conditions under which you would approve it, not to produce a verdict.

**If you already pay teams and vendors who build agents,** bring them the guide's seven requirements. Ask your identity provider (IdP), your SIEM and any agent vendor which ones they can show working in your stack today.

**If nobody has defined the trust boundary,** write down what counts as untrusted content in your environment. Clinton says every later agent decision gets easier once that line exists.

**If the risk register is reviewed quarterly,** automate it, possibly by integrating an agent with the security review process. A quarterly register can't govern systems that change faster than new risks can be documented.

**If findings have no clear owner,** route them to humans with the authority to accept risk. Under ISO 42001 or something similar, supported by a live register and an executive risk council, re-scores go to those who can accept them and flagged vendor terms go to the negotiators. Organizations with ISO 27001 can often add 42001 incrementally with their current auditor.

**If the plan is to wait for zero risk,** Clinton's answer is that this means waiting forever; he expects the advantage to go to organizations that learn to size and accept the risk now. Supporting controls, attestations and white papers are at trust.anthropic.com.